Customizations from a regulated team could turn into the security escalation that a Claude Enterprise rollout is trying to avoid. Pluto, in the Claude Academy example, handles this by putting Payments & Trust under an approve-first posture. Its four other units have more room: people there build as they like, share inside their group, and meet a reviewer only when something spreads past the group. That looser posture is named "open build, reviewed spread".